**`vaults().create`: input and return value in Java**

`vaults().create` accepts one `VaultCreateParams` and hands back a new vault, the Claude Managed Agents (beta) object that stores MCP server credentials. In the Anthropic Java SDK the params are built with a `displayName`, such as "Alice", and `metadata`. Calling `id()` on the result gives a string like `vlt_01ABC...`.

```java
var vault = client.beta().vaults().create(VaultCreateParams.builder()
    .displayName("Alice")
    .metadata(VaultCreateParams.Metadata.builder()
        .putAdditionalProperty("external_user_id", JsonValue.from("usr_abc123"))
        .build())
    .build());
System.out.println(vault.id()); // "vlt_01ABC..."
```